Two tasks sit on Elena's list at a healthcare scheduling company. She has notes from a round of user interviews that need to become something her team can act on, and she has a finished booking screen that engineers are waiting to build. She usually sorts notes by hand and types out specs herself.

The Design plugin for Claude ships with a skill for each task, called by a slash command. `/research-synthesis` synthesizes user research into themes, insights and recommendations, which suits the interview notes. `/design-handoff` generates developer handoff specs from a design, which suits the booking screen. Elena adds the Design plugin, then opens `/research-synthesis` in Claude for the research and `/design-handoff` for the engineers. If her admin manages plugins, the Design plugin may not be available to her yet.